Developer Mode is a Discord option under **User Settings → Advanced** that exposes snowflakes, the numeric IDs Discord gives to users and channels. With it enabled, right-clicking a user offers **Copy User ID**, and right-clicking a channel offers **Copy Channel ID**. A person's own ID comes from right-clicking their avatar in the lower-left. The Claude Code Discord plugin needs these IDs for adding users to its allowlist by hand and for enabling guild channels.